A general counsel runs a department in which one group handles staff matters, another negotiates vendor deals, and others cover data and board work. Each writes differently, and he wonders whether one set of AI instructions has to fit them all.

It does not, according to Anthropic's December 8, 2025 article on how its legal team uses Claude. The article says that different Skills serve different specialties, and names four: employment, commercial, privacy and corporate. Skills are files containing instructions, scripts and resources that Claude loads dynamically when relevant to a task, packaging expertise into reusable workflows. One skill can teach Claude to write like an employment lawyer, while another teaches it to format memos the way a product lawyer would. For the general counsel, that means a separate skill per practice area, each holding that group's own conventions.